**Q: I turned on `event_deltas` for my Claude Managed Agents session stream. The coordinator's text shows up live, but the subagents go silent for minutes. Bug?**

That is the intended design. Previews, the text fragments streamed while the model generates, are thread-scoped: a connection previews only the thread it reads. The session-level stream previews the primary thread, where the coordinator runs. A child thread's previews appear only on that child's own stream:

```
GET /v1/sessions/{session_id}/threads/{thread_id}/stream
```

That stream accepts the same `event_deltas` parameter as the session-level one. Without it, a subagent's output becomes visible only after its whole turn is buffered. Both streams use the `managed-agents-2026-04-01` beta header.